**Interception CA and serving CA (Claude Code self-hosted Agent Proxy)**

The interception CA and the serving CA are the two certificate authorities (CAs) that a Claude Code self-hosted runner must trust when it works behind the self-hosted Agent Proxy, which is in public beta. The runner itself needs that trust, and so do its sessions, git included. Calls to `api.anthropic.com` are not exempt. One deployment differs: when a TLS terminator sits in front of the proxy, runners trust the CA that signs the terminator's certificate in place of the serving CA.